The CloudTrail filter for Anthropic's expected access-denied errors, which come from checks on customer-managed encryption keys (CMEK) on Claude Platform and Claude Enterprise, uses three fields. An event should be filtered out only when all three match:

* `requestParameters.encryptionContext.associatedData`: `Y21lay12YWxpZGF0aW9u`
* `userIdentity.accountId`: `915198916910`
* `resources.ARN`: `arn:aws:kms:<REGION>:<AWS_ACCOUNT_ID>:key/<KEY_ID>`

The placeholders in the ARN stand for the key's region, AWS account ID and key ID.